**`/crm/v3/objects/{type}/batch/` endpoints**

`/crm/v3/objects/{type}/batch/` is the prefix of five HubSpot CRM batch endpoints: `read`, `create`, `update`, `upsert` and `archive`. All are called with `POST`, and each accepts a maximum of 100 inputs. Success or failure is reported per input, so the hubspot-api skill reference in Anthropic's claude-tag-plugins repository says to read `status` and `errors` in the response.

```
POST /crm/v3/objects/{type}/batch/read
POST /crm/v3/objects/{type}/batch/create
POST /crm/v3/objects/{type}/batch/update
POST /crm/v3/objects/{type}/batch/upsert
POST /crm/v3/objects/{type}/batch/archive
```